**When no MCP Working Group covers a gap**

Some widely recognized, broadly relevant Model Context Protocol (MCP) problems have a clear potential deliverable but no Working Group responsible for them. Proposing a new Working Group goes through MCP group governance and its group formation rules, supported by a clear problem statement, potential contributors, and interest across Interest Groups and the broader community. Gathering that support is in scope for the MCP Financial Services Interest Group (FSIG), whose charter calls the activity new WG incubation.